**I pointed my MCP tunnel route at a server on `127.0.0.1` and got `IP validation failed: <ip> is not a private address`. Isn't localhost about as private as it gets?**

Not by the proxy's definition. mcp-proxy, Anthropic's proxy in an MCP tunnel, expects the upstream MCP server to resolve to an RFC1918 private address (`10/8`, `172.16/12`, `192.168/16`). Loopback addresses like `127.0.0.1` and public IPs fall outside that space, and the proxy refuses them by default as protection against server-side request forgery (SSRF).

The mcp-tunnels plugin's `/create-docker-mcp-tunnel` command offers two fixes. You can run the upstream as a Compose service on the proxy's network. Alternatively, you can set `upstream.allowed_ips` narrowly and deliberately, avoiding `0.0.0.0/0` outside local testing.